**Unreferenced `defer_loading: true` tools**

`defer_loading: true` keeps a tool out of Claude's context until something refers to it. This matters for the prefix check, which the Claude API runs on thinking blocks returned to models with preserved thinking, such as Claude Sonnet 5.6. The check normally fails when `tools` differs from what preceded a block. A deferred tool that nothing has referred to is excluded, so it doesn't count as a change. The exclusion is stated only for that unreferenced state.